A product manager who is writing an internal guide wants to tell colleagues how far they can reshape a chart by chatting with Claude, and she would like the precise operation names to back it up.

Sisense MCP, the connector that links Claude to Sisense analytics, lists nine widget and chart tools:

```
createWidget
updateWidgetTitle
updateChartType
rebindWidgetQuery
updateWidgetSorting
updateChartTrendForecast
updateWidgetStyle
updateWidgetDataOptions
updateChartMeasureTypes
```

Her guide can pair the list with what the connector lets users do: chart a result and then refine it by adding a filter, switching the chart type or breaking a metric down another way, each turn building on the last. It should also prevent one misreading. Although the names contain "create" and "update", the connector never creates, edits or deletes widgets in Sisense.